**Q: All my evaluations are green across Haiku, Sonnet and Opus. My understanding is that this completes testing for an Agent Skill. Correct?**

That covers half of the testing items. Anthropic's pre-sharing checklist for Agent Skills lists four, and you have done two: creating at least three evaluations and testing on the three model families. Testing with real usage scenarios is a separate item, so run the Skill against the kinds of requests people will actually make. Real requests also let you verify that Claude can navigate the Skill's directory structure.

The last item is incorporating team feedback. It is marked "if applicable," so it depends on your situation. If colleagues have tried the Skill, fold their comments in before you share it.